Omar, who runs a small bike shop, spots a charge for Claude that he doesn't understand. He remembers a support link from a banner in an earlier chat and thinks about using it to reach a live person at the company.

That link would lead to the wrong place. Crisis helplines, Koko (the nonprofit behind the safety plan tool), and Anthropic are separate organizations. Helpline responders are not Anthropic employees; they specialize in emotional and mental health support. Neither they nor Koko can address questions about Claude, accounts, technical issues, or billing. For his charge, Omar should visit the support center at support.claude.com, and for account questions he can check his account settings for help options. If his concern were a particular answer, the thumbs down button on any Claude response would let him flag it.